`ANTHROPIC_IDENTITY_TOKEN` holds the literal JWT from an identity provider as a string, and the Anthropic SDK uses it for a Workload Identity Federation exchange on Claude Platform. It fits platforms that inject the token as an environment variable rather than a file. Its alternative, `ANTHROPIC_IDENTITY_TOKEN_FILE`, holds a filesystem path. The SDK rereads that file on every exchange, which keeps projected tokens that rotate on disk current. One of the two variables is required for federation through environment variables.

```bash
export ANTHROPIC_IDENTITY_TOKEN="eyJhbGciOiJSUzI1NiIs..."
```